**Can a website embedded in an MCP App redirect or submit forms? Mine bounces through a second domain before it lands on the dashboard.**

Within limits, yes. A site in an `<iframe>` inside an MCP App view, which is one rendered instance of your app's UI in Claude, can navigate its own frame and submit forms to its own origin. It can't navigate the Claude page around it.

Redirects need more care. The destination and each origin that the redirect passes through must all be origins that Claude allows. If your frame goes from `https://editor.example.com` through `https://auth.example.com` to `https://dashboard.example.com`, Claude has to allow the intermediate origin as well as the final one. Declare every origin that you embed in `frameDomains`.